In an Anthropic-hosted environment, a Claude Code cloud session can work with GitHub even though its VM never holds the user's GitHub credentials. Those credentials are kept encrypted on Anthropic's servers. When the VM performs a GitHub operation, the credential is attached server-side as the operation passes through an intermediary. That intermediary is the GitHub proxy.